A computer science student building a meeting bot for a capstone project knows the pieces exist but not their order. Should the event handler be attached before or after joining?

The `main.cpp` in the Zoom plugin's session-join example for the Zoom Video SDK on Linux answers this with seven steps. It creates the SDK object, initializes it, registers the delegate (the object that receives callbacks), fills in a `ZoomVideoSDKSessionContext`, joins, runs the GLib main loop, and finally cleans up. The listener is therefore in place before the join call.

```cpp
video_sdk_obj = CreateZoomVideoSDKObj();                       // 1
ZoomVideoSDKErrors err = video_sdk_obj->initialize(init_params); // 2
delegate = new BotDelegate();
video_sdk_obj->addListener(delegate);                          // 3
ZoomVideoSDKSessionContext session_context;                    // 4 (then set its fields)
IZoomVideoSDKSession* session = video_sdk_obj->joinSession(session_context); // 5
g_main_loop_run(g_loop);                                       // 6
video_sdk_obj->cleanup();                                      // 7
DestroyZoomVideoSDKObj();
```